A museum is captioning its digitized photo archive through Google Cloud Vertex AI. One script crawls through the backlog a request at a time, and a settings screen shows a list of model names that someone updates by hand.

Message Batches suits the backlog, and the Models API suits the model list. Both are generally available only on the first-party Claude API and Claude Platform on AWS, which Anthropic operates. Neither is supported on Vertex AI, Amazon Bedrock or Microsoft Foundry, so the museum has to send this work to one of the two supporting platforms or keep its scripts.

Two more features follow the same map. The `inference_geo` parameter for data residency is generally available on those two platforms only, and the advisor tool, a server-side tool, is offered on the same two but in beta. Moving to Bedrock would not unlock any of the four.